**Q: Is there anything in Claude's plugin marketplace that helps with Stripe chargebacks?**

Yes, ChargebackDesk is a plugin made for that job. It is listed in the Claude marketplace at claude.com/marketplace/plugins/chargebackdesk, and its listing gives its purpose as responding to Stripe chargebacks and disputes before the deadline. The listing's own words are "Respond to Stripe chargebacks and disputes before the deadline." As ChargebackDesk describes the plugin, a user sees each dispute, gathers evidence from their own records and reviews the response. Stripe is the payment service that the ChargebackDesk listing names.